A hotel group's operations wiki has a generated page that files every Claude API key under a heading for its owner. The generator looks up a workspace ID for each key and crashes on the one key that covers the whole company.

In API version `2026-10-21`, the Admin API describes a key's reach in a `scope` object. A key scoped to the organization carries `"scope": {"type": "organization"}`, and that object has no `workspace_id` at all. A key scoped to a workspace reports the workspace's real ID at `scope.workspace_id`, and the default workspace is no exception.

The generator therefore needs two paths. In Python, with `key` as a parsed JSON key object:

```python
scope = key["scope"]
if scope == {"type": "organization"}:
    heading = "Whole organization"
else:
    heading = scope["workspace_id"]
```